Drawing the architecture for a language school's conversation-practice agent, a solutions engineer reaches the box labeled "where it runs" and a note from her manager asking whether any option is out of beta. Claude Managed Agents has two supported platforms: the Claude API and Claude Platform on AWS. Its status is beta on each, so choosing between them does not change the answer for her manager. Choosing another model doesn't change it either, because the Claude Console agent builder, the visual interface for creating and testing these agents, is in beta on every model. She writes both platform names in the box, marks each one beta, and adds the required beta header, `managed-agents-2026-04-01`, to the notes for the developers who will run the agent from code through the API.